**Q: How does the 3-statement-model skill prove the statements actually tie?**

Two checks are shown to the user. In Anthropic's 3-statement-model skill (repository anthropics/financial-services), once the Balance Sheet is built, Claude presents the balance check, Assets = Liabilities + Equity, for every period. It confirms with the user before moving on to the Cash Flow Statement.

After the Cash Flow Statement is built, Claude presents the cash tie-out, which tests that ending cash on the Cash Flow Statement equals cash on the Balance Sheet. The user confirms that result before the model is finalized. Both checks are part of the skill's step-by-step verification, which breaks at each statement to catch errors early.